**Q: I built a new S3 bucket and named its roles like our older setup did, `anthropic-efs-ingest` and so on. Activation says Anthropic couldn't assume the verify role. Fixed names are fine, aren't they?**

Not for a new bucket. When activating External Storage (customer-owned storage for Enterprise Frontier Safeguards, beta) through the Admin API, a new bucket whose IAM roles have fixed names fails this check. Delete this External Storage, register a new bucket name, and use Anthropic's setup file.

More generally, when the first `message` in `error.details.failed_checks` starts with "Anthropic could not assume the verify role", check in this order:

1. The names of your IAM roles.
2. Whether you created the setup from Anthropic's setup file.
3. Whether an AWS organization policy is blocking Anthropic.